**`compact-2026-09-04` on regular conversation turns**

The `compact-2026-09-04` beta flag on the Claude API is needed in two places. It enables the on-demand compaction request that returns a summary of earlier messages, and it is also required on the conversation's ordinary requests once that summary has been placed in the history. A simple option in Python is to pass the flag on every turn of a conversation that uses on-demand compaction. Here `request` contains the normal parameters and the history.

```python
message = client.beta.messages.create(
    **request,
    betas=["compact-2026-09-04"],  # needed once the history holds a summary
)
```